Nothing can be printed from a session that has been archived, from one where no run has started, or from one where a run hasn't finished. A developer who meets any of these situations has to do without the plan's text and reason from the events and threads available, stating that limit openly. The text in question is the dynamic workflow, which a Claude Managed Agents (beta) agent writes for a workflow run and which is obtainable only from that agent, in a paid turn after the work is done.